The Claude API's beta Remove a Telemetry Destination Workspace endpoint answers with HTTP 404 when the workspace in the request is not on the destination's workspace list. For example, `DELETE /v1/organizations/telemetry_destinations/{destination_id}/workspaces/{workspace_id}` sent for a workspace that the list doesn't contain returns 404 rather than a removal confirmation. A destination that has no list at all is a separate case and produces a 400.